A self-hosted Agent Proxy for Claude Code that refuses to start after being placed behind a TLS terminator may still have its own certificate settings in place. Once a load balancer or another proxy in front handles TLS (`SELF_HOSTED_AGENT_PROXY_TLS_TERMINATED_IN_FRONT=true`), the Agent Proxy holds neither a listener certificate nor a key. Its service unit on a VM, or its pod spec in Kubernetes, must therefore omit the two variables that name those files: `SELF_HOSTED_AGENT_PROXY_TLS_CERT_FILE` and `SELF_HOSTED_AGENT_PROXY_TLS_KEY_FILE`.